An indie game studio wants Claude to call its own functions in two places: a community site written in PHP and a match server written in Rust. The lead programmer hopes that neither codebase needs hand-written code for the request, run-the-tool, send-results cycle.

Only one of them gets that. The tool runner, the SDK helper that executes tool functions and returns their results to Claude until it stops calling tools, is in beta in seven SDKs: Python, TypeScript, Java, Go, Ruby, PHP and C#. The PHP site can use it; PHP's `BetaRunnableTool` wraps a run closure around a hand-written schema.

Rust is not on that list. The match server uses the manual agentic loop, in which the studio's code calls the Claude API, detects tool use requests, runs the functions, sends back the results and repeats.